To let a person approve or refuse a dangerous shell command in Claude Code, one plugin stops Claude's Bash call, measures what would be affected, and presents a pane offering Proceed and Cancel. Choosing Proceed lets the command run, while choosing Cancel refuses it and passes the refusal, with its reason, back to Claude. Only the commands classed as risky are held, and all others go through as normal. This is the behavior of the Blast Radius mod in anthropics/claude-code-playground.